**Q: I'm drafting my first protocol with Anthropic's clinical-trial-protocol skill. What will it say about how endpoints get measured?**

For the primary endpoint in protocol Section 8.1 (Efficacy Assessments), the skill tells Claude to describe the measurement procedure and the instrument or scale: its name, range and clinically meaningful difference, plus a validation reference if it is a validated scale. Timing follows the protocol's Schedule of Activities. The text names who assesses: a trained investigator, blinded assessor, central reader or the participant by self-report. It also covers standardization procedures and data collection through source documents and entry in the electronic Case Report Form (eCRF). Each of the 2-5 secondary endpoints gets similar detail.